Binder Gauntlet is a skill in the Life Sciences Marketplace for Claude Code (anthropics/life-sciences), with the plugin ID `binder-gauntlet@life-sciences`. It does three things with de novo designed protein binders. It validates them using independent re-prediction and controls, it profiles their developability, and it writes a dossier that states what was not checked. The README adds a limit: "All results are computational predictions."